Async tools are not supported by the tool runner in the Claude API's Go SDK, the beta helper (`BetaToolRunner`) that otherwise automates tool use. They require a manual loop, in which the developer's code executes the tools and returns the results. The standard manual tool loop is not the right template for them either: follow the pattern specific to async tools.